**Checklist before starting a worker that serves custom tools**

Use this list when a Claude Managed Agents self-hosted sandbox worker is about to serve custom tools, which are tools implemented in your own code. It assumes the SDK's `EnvironmentWorker`, available in Python, TypeScript and Go.

- [ ] **Platform and status.** The feature is a beta on the Claude API and on Claude Platform on AWS. Its beta header is `managed-agents-2026-04-01`.
- [ ] **Working directory.** The path passed as `workdir`, such as `/workspace`, has been created. It must be in place before the worker process starts.
- [ ] **Credentials on the host.** `ANTHROPIC_ENVIRONMENT_KEY` and `ANTHROPIC_ENVIRONMENT_ID` are set. The Claude API key can be left off the worker host, since the environment key is what permits the worker to post custom tool results.
- [ ] **Both halves of each tool.** The agent's `tools` contain a `custom` entry, the worker has an implementation registered, and the two names match.
- [ ] **Permission handling.** The SDK worker acts on the permission outcome of each custom tool call in certain SDK versions, so confirm that your installed version is one of them. If you replace the SDK worker with your own, build the same behavior in.
- [ ] **Stored data.** Sessions hold state, and transcripts remain until you delete them. Managed Agents is ineligible for zero data retention (ZDR) apart from self-hosted Managed Agents under Legacy ZDR.

If you deploy on Claude Models on Google Cloud (Anthropic managed), the credential item changes. There you supply a worker of your own, it uses Google Cloud credentials where other workers use the environment key, and it delivers every custom tool result as a `user.custom_tool_result` event.